`attribution` and `includeGitInstructions` are two Claude Code settings that control git-related context Claude Code adds on its own. The `attribution` setting changes or removes the attribution lines for commits and pull requests. Setting `includeGitInstructions` to `false` removes Claude Code's built-in instructions for commits and pull requests.